**If TRES position queries need a protocol name, how does the validation skill know which protocols a wallet is in?**

It asks DeBank first. The `tres-asset-balance-validation` skill in the TRES Finance plugin for Claude Code fetches DeBank's `all_complex_protocol_list` for each wallet to discover which protocols have positions. It then maps the DeBank protocol names to TRES application names, which are lowercase and hyphenated, as in `"aave-v3"` or `"uniswap-v4"`. Those names supply the `application` parameter of the TRES `getStatelessWalletsPositions` query. The discovery step matters because, according to the skill, that query returns empty results when no `application` filter is given.